**Where the Claude Tag spend limit comes from**

The Claude Tag spend limit exists only after a person saves one in claude.ai. Until that happens, Claude Tag, which covers Claude's use in Slack, has no monthly limit of its own. For this reason the limit needs a check before Claude is turned on in a newly connected Slack workspace, including when Terraform does it through the Claude Tag API. That API is in beta and available to Claude Enterprise organizations only.